**Preferred flow of testdino-runs**

`testdino-runs`, a skill in the TestDino plugin in the GitHub repository anthropics/claude-plugins-community, sets out a preferred five-step flow for inspecting automated test results:

1. Call `health` if `projectId` is not known.
2. Use `list_testruns` to find the relevant run.
3. Use `get_run_details` for one specific run.
4. Use `list_testcase` or `get_testcase_details` for deeper failure analysis.
5. Use `debug_testcase` when the user wants historical debugging context for a failing test.

The first and last steps are conditional.